**`--load-requests 500 --load-rate 50` in the MCP Inspector CLI**

The pair `--load-requests 500 --load-rate 50`, used with `--load` in the MCP Inspector CLI, makes exactly 500 load-test calls and starts them at no more than 50 per second. The first flag fixes the number of calls and the second caps the start rate. This command applies them to a tool named `search` with the argument `query=mcp`:

```bash
mcp-inspector --cli <server> --method tools/call --tool-name search \
  --tool-arg query=mcp --load --load-requests 500 --load-rate 50
```